**Decision Guide: Claude Opus, Claude Sonnet or Claude Haiku?**

Selecting a Claude model means settling a trade-off, with intelligence on one side and speed and cost on the other. The lineup has three families, Opus, Sonnet and Haiku, and each one resolves that trade-off differently. Three questions lead to the right family.

**1. Is intelligence the top priority?**
If the tasks are complex and depend on strong reasoning, pick Claude Opus. This is a deliberate decision to put quality ahead of both speed and cost, so it suits work where a better result justifies paying more and waiting longer.

**2. Does speed matter more than anything else?**
If so, pick Claude Haiku. Two situations point this way. One is real-time interaction, where a person is waiting for each reply. The other is high-volume processing, where many requests have to be handled with the fastest possible responses.

**3. Does the application need some of everything?**
When no single priority dominates, pick Claude Sonnet. Most applications benefit from its mix of intelligence, speed and reasonable cost.

**Sample cases**

- A live chat window on a retail site, where customers expect immediate answers: Claude Haiku.
- A job that sorts a very large number of short product reviews as quickly as possible: Claude Haiku.
- A difficult planning problem with many interacting requirements, where the quality of the reasoning outweighs time and cost: Claude Opus.
- A general business application with moderate demands on quality, responsiveness and budget alike: Claude Sonnet.